New Claude accounts made at claude.ai are opened in one of two ways, depending on how you started. After clicking "Continue with Google", you follow the Google prompts. After entering an email address and clicking "Continue with email", you use the login link that arrives by email. Either path gives you access to the new account, from which you can then upgrade to the Claude Pro plan.